The Default permissions of the Microsoft 365 connector for Claude Desktop in Claude for Government are eight Microsoft Graph permissions that come pre-selected under **Access** on the Config page: `Mail.Read`, `Mail.Read.Shared`, `Calendars.Read`, `Calendars.Read.Shared`, `Files.Read.All`, `Sites.Read.All`, `Chat.Read`, and `OnlineMeetings.Read`. Each one that stays selected must also be added as a delegated permission to the connector's Microsoft Entra app and approved there.